**Q: My skill folder under `anthropic-skills` stopped loading in Claude Code. A teammate says `claude-ai` is off limits too?**

Only partly true now. Claude Code 2.1.282 (September 24, 2026) reserved both names. `Skill(anthropic-skills:*)` and `Skill(claude-ai:*)` allow rules covered only skills synced from claude.ai. Skill folders, command files and workflow commands in those namespaces stopped loading, while a plugin so named still loaded but yielded name ties to synced skills. MCP servers under those names listed no skills or prompts until renamed, though their tools still worked.

Version 2.1.283 (September 25, 2026) reverted the `claude-ai` reservation: items with that name loaded again, and `Skill(claude-ai:*)` rules became ordinary prefix rules. That revert did not cover `anthropic-skills`, so rename your folder.